`ANTHROPIC_API_KEY` holds the Anthropic API key that the Rust MCP (Model Context Protocol) client needs in the tutorial from docs version 2026-07-28. The key is obtained from the Claude Console and written to a file named `.env`. It must be kept secure, and `.env` is added to `.gitignore` so that Git ignores the file.

```bash
echo "ANTHROPIC_API_KEY=your-api-key-goes-here" > .env
echo ".env" >> .gitignore
```